High-volume parsing goes to Claude Haiku, while synthesis and executive output go to Claude Sonnet. An orchestrator makes that choice task by task and passes work among four kinds of specialized Claude agents, which parse inventory, translate dialects, validate guardrails and generate summaries. Every agent has access to only the tools its stage requires. This staged pipeline is the structure of each workflow in Caylent Accelerate, Caylent's delivery system for customers on AWS.